`@anthropic-ai/bedrock-sdk`, Anthropic's TypeScript Bedrock SDK, gained two client features in June 2026. Version 0.30.0, released on 2026-06-05, added support for middleware on the client. Version 0.32.0, released on 2026-06-30, began passing the client logger to the AWS credential provider chain.